**Is an identity provider connection offered on the sign-in page after a change?**

When the setting that controls whether the sign-in page offers an identity provider connection is changed, the Claude Compliance API logs an `org_idp_connection_updated` activity with the `action` value `shown_at_sign_in_changed`. The resulting state is a true-or-false value describing the situation after the change. Activities with any other `action`, such as `renamed`, do not set it. In the response from GET `/v1/compliance/activities`, this value is the `shown_at_sign_in` field.